**Q: Last I heard, schema-constrained JSON from Claude was experimental and only on Anthropic's own API. We run Claude through cloud providers. Are we out of luck?**

That picture doesn't match the current status. Structured outputs, the feature that makes Claude's response follow a JSON schema sent with the request, is stable on each of these platforms:

- Claude API
- Amazon Bedrock
- Amazon Bedrock (bedrock-runtime)
- Claude Platform on AWS
- Claude Models on Google Cloud (Anthropic managed)
- Claude Models on Google Cloud (Google managed)
- Microsoft Foundry

So AWS, Google Cloud and Microsoft Foundry deployments are all covered, including both management options on Google Cloud. You also need a model that supports structured outputs, such as `claude-opus-5-6`, `claude-sonnet-5-6` or `claude-haiku-5-5`.